Claude Code managed settings on a computer decide whether the organization's Enterprise Admin Console has any effect there. If the computer has such settings and they don't name the organization, Claude Code ignores the console completely, both in the terminal and in VS Code. The hooks that the organization set in the console's JSON therefore don't run on that computer.